The top videos of the last 30 days, together with views, watch time and subscribers gained and lost, make up one ready-made YouTube channel report available in Claude. Users of the Windsor.ai for YouTube & Video plugin get this report from a single command that the plugin includes:

```
/channel-report
```